Counting strict tools and checking who manages your encryption keys are both part of a move to Claude Fable 5.2. Going past 20 strict tools, or past another of the model's schema complexity limits, produces a 400 error, even though Claude Opus 5.6 accepted up to 256 strict tools. Separately, an organization that uses customer-managed encryption keys (CMEK) has to take `strict: true` and `output_config.format` out of migrated requests and check responses in application code. Both points concern structured outputs, a feature that CMEK organizations have on Claude Opus 5.5 but not on Claude Fable 5.2.